# Data sheet: Claude mid-conversation system messages

**Purpose.** The feature changes Claude's system instructions partway through a conversation while keeping valid the cached prefix, meaning the earlier part of the prompt that prompt caching reuses. A companion beta, mid-conversation tool changes, does the same for tool availability. In the Messages API both travel in a `role: "system"` message appended to `messages`, so neither the top-level `system` field nor `tools` has to be edited.

**Models.**

| Family | Model IDs |
| --- | --- |
| Fable | `claude-fable-5-2`, `claude-fable-5-1`, `claude-fable-5` |
| Mythos | `claude-mythos-5-2`, `claude-mythos-5-1`, `claude-mythos-5` |
| Opus | `claude-opus-5-6`, `claude-opus-5-5`, `claude-opus-5`, `claude-opus-4-8` |
| Sonnet | `claude-sonnet-5-6`, `claude-sonnet-5-5` |
| Haiku | `claude-haiku-5-5` |

The beta for tool changes runs on this same set. An application on any other model has two choices: move to a listed model, or keep its instructions in the top-level `system` field.

**Platforms.**

| Platform | Status of mid-conversation system messages |
| --- | --- |
| Claude API | Stable |
| Claude Platform on AWS | Stable |
| Amazon Bedrock | Stable |
| Amazon Bedrock (`bedrock-runtime`) | Stable through InvokeModel only, not Converse |
| Claude Models on Google Cloud (Anthropic managed) | Stable |
| Claude Models on Google Cloud (Google managed) | Stable |
| Microsoft Foundry | Stable |

The stable label belongs to system messages. Tool changes remain in beta and need a beta header.

**Data retention.** Mid-conversation system messages are eligible for zero data retention (ZDR), with restrictions applying to Covered Models. They are a request-shape capability of the Messages API: the messages follow the standard inference path, and the server stores nothing after the response.